A fitness-coaching app has been rebranded, and its project area in the Claude Console still carries the old product name. It also shares a color with the staging area, so people confuse the two. The admin considers building a new one from scratch.

No rebuild is needed, because a Claude Platform workspace's name and color can be edited in the Console. On the Workspaces page (`platform.claude.com/settings/workspaces`):

1. Select the workspace from the list.
2. Open the **More actions** menu (three dots) and select **Edit details**.
3. Update the name or color and save the changes.

One limit matters if the app runs in the default workspace, which every organization has. The default workspace cannot be renamed, archived or deleted, so the new product name can go only on a workspace that the organization created.